**What are those cards next to the chat in Claude Desktop's Code tab, and why don't I always see them?**

Those cards are the session details panel. In the Code tab of Claude Desktop, which is where Claude Code lives in the desktop app, the panel sits beside the chat and tells you three things about the current session: where it runs, what it has changed, and what it is running at the moment. Two conditions decide whether it shows up. You need to have started a session, and the chat area has to be wide enough to fit the panel. If you haven't begun a session yet, or the chat is too narrow, the cards won't appear.